**Method names for get-info, fetch and remove on a single Claude file (Java)?**

*Quick one. I keep typing `get` and `remove` on `client.files()` from muscle memory.*

The Claude Java SDK names them `retrieveMetadata`, `download` and `delete`. Each takes the file ID as a `String`, the same value that `id()` returns on the `FileMetadata` from an upload.

```java
client.files().retrieveMetadata(fileId);  // look up the file's metadata
client.files().download(fileId);          // download the file
client.files().delete(fileId);            // remove the file
```

Pick `retrieveMetadata` when you want information about a file that is already uploaded, `download` when you want the file, and `delete` when you want it removed. All three belong to the Files API, which is out of beta; calling them with no beta header needs SDK 2.56.0 or later.